**Always allow in a Code session**

**Always allow** is the lasting approval that a Code session in Claude Desktop 20.12914.0 or later offers for a local Microsoft 365 connector write tool, apart from the eight send tools, `outlook_delete_event`, `outlook_respond_to_event` and `outlook_set_vacation`. It adds an allow rule for the tool to the user's Claude Code settings, so it covers every project. On an SSH host or in WSL, an approval covers only that session. In Claude Desktop 20.24353.0 or later, **Always allow** on an SSH host can also cover later sessions on that host.